"I want a few more samples of two test cases, but I can't lose the numbers I already have," says an analyst comparing two versions of a chatbot.

The as-tool run of the support-desk example in Anthropic's anthropics/single-agent-loop-kit repository handled this by using new names. A variant there is a named eval run, and the two full ones were `baseline` and `v1`, where `v1` calls the `diagnostics` subagent as a tool. At the first check-in on 2026-10-09, the person asked for tasks t01 and t10 to be rerun. Each got 4 reps, between 14:13 and 14:17 UTC, with 0 harness errors.

The reruns were written as `baseline-t01-t10`, run from `main` (0610370), and `v1-t01-t10`, run from `as-tool-diagnostics` (52251d4). Because the names were new, the original `baseline` and `v1` results stayed as they were.